**Match the fix to the cause of the pause**

Two things can pause a dynamic workflow run in a Claude Managed Agents session (beta), and each has its own way back. If the session reached its budget, the runs paused there restart when you raise the budget or remove it. If your client's `user.interrupt` paused a run, extra budget may leave it where it is. That run calls for a request to the agent to resume, sent as a `user.message`.